**Q: I can't read Japanese, but a colleague told me the Japanese text for the freee plugin says Claude can give advice as well as carry out freee tasks. Is she right?**

She is. The Japanese description in the freee plugin's Claude marketplace listing reads: 「claudeに話しかけるだけで、やりたかったfreeeの操作が完了し、あなたの見たい形でデータを見たり、アドバイスを得ることができます。」 It makes three claims. Just by talking to Claude, you can complete the freee operations you wanted to do. You can view your data in the form you want to see it. And you can get advice. The sentence before it invites users to connect freee's various products, such as freee会計, 人事労務 and 請求書, to Claude in order to register and analyze data.